**Q: I'm looking through what Rippit lets Claude call. Is there anything for tables and data loading, or is it worksheet tools all the way down?**

The Rippit plugin for Claude has a set of table and data tools alongside its worksheet tools. On the data side there are `list_data_sources` and `upload_csv`. Five more are named for tables and columns: `read_table`, `describe_table`, `describe_column`, `aggregate_table` and `pivot_table`. The plugin also provides two tools outside those groups, `get_report_guide` and `ping`. Several of these names match capabilities in Rippit's marketplace listing, which says that Claude can bring in data from CSVs and files and can aggregate, pivot and filter results across millions of rows.